Two sales teams at Kwame's company have merged, and as operations analyst he has to inspect one Zoom group, update it, and remove the other.

Each of those actions targets a single group through `/scim2/Groups/{groupId}` in the Zoom SCIM2 API, Zoom's API for managing users and groups. According to the Zoom Plugin's SCIM2 reference in Anthropic's knowledge-work-plugins repository, that path accepts three methods, each with its own operation ID:

```
GET    /scim2/Groups/{groupId}   Get a group      groupSCIM2Get
PATCH  /scim2/Groups/{groupId}   Update a group   groupSCIM2Update
DELETE /scim2/Groups/{groupId}   Delete a group   groupSCIM2Delete
```

Kwame substitutes the surviving group's identifier for `{groupId}`, fetches it with GET and changes it with PATCH. He then sends DELETE with the identifier of the group that is no longer needed.